Weeks after sending his recipe-database connector to the Claude directory, Oluwaseun still doesn't see it listed. He suspects a reviewer wanted something fixed, but he doesn't know where those comments would be.

The submissions dashboard in the developer portal at claude.ai/directory/manage answers this. It lists each of his organization's submissions with its current status. Opening a submission shows its full details and any reviewer feedback. When Anthropic requests changes, the feedback appears on that submission's detail page, and that same page is where Oluwaseun addresses it and resubmits. His steps are to open the dashboard, check the status beside the recipe connector, open the submission, read what the reviewer asked for, make the changes, and resubmit.